A startup's only IT engineer manages every Mac with Santa and wants a single rule that lets Claude work this month and still work after the next update.

Claude Desktop on third-party (3P) runs chats, tasks, and Code sessions through its agent helper, a binary that on macOS is Developer ID signed and notarized. Its signing identity has two parts:

* Team ID: `Q6L2SF6YDW` (Anthropic PBC)
* Signing ID: `com.anthropic.claude-code`

In Santa, he creates a `TEAMID` allow rule for `Q6L2SF6YDW`. That rule covers the helper across version updates. A rule tied to the file's location is a poorer fit, because the helper's path includes a `<build-id>` folder whose 12-character name differs from one build to the next.